**Background runs and the guarding they require**

Background execution is how a client for a Claude Managed Agents session with async tools handles a slow tool. The loop that reads the event stream hands the call off and goes straight back to reading. Calls can then overlap, so anything the tools share needs protection. A Python client can guard approvals with a lock, where `approve()` is the developer's own function:

```python
approval_lock = threading.Lock()  # a person sees one approval at a time

with approval_lock:
    result = "allow" if approve(call) else "deny"
```